**Q: My app needs to see who a Zoom task is assigned to, and sometimes change that. What permissions should I be looking at?**

Look at the four `tasks_assignee` scopes among Zoom's classic OAuth scopes, which are listed in the Zoom plugin's `classic-scopes.md` reference in Anthropic's knowledge-work-plugins repository. For seeing who is assigned, `tasks_assignee:read` and `tasks_assignee:read:admin` are both associated with "Get assignees of a task". For changing assignments, `tasks_assignee:write` and `tasks_assignee:write:admin` both cover "Add assignees to a task" and "Remove Assignee from task". The get API is listed only under the two read scopes, and the add and remove APIs only under the two write scopes.